**Review comments on a draft slide about Claude terminal-agent costs**

The draft puts Anthropic's Terminal-Bench 3 figures for Claude Opus 4.7, Claude Opus 4.8 and Claude Opus 5 in one table with a Claude Opus 5.5 score. Terminal-Bench tests agents on terminal tasks. Four changes are needed.

**Remove the Claude Opus 5.5 system card score from this table.** That result is Terminal-Bench 4.0, run in Claude Code at `max` effort. The other rows are version 3.0 on Claude Managed Agents at `high` effort, and the two sets are not comparable. The public leaderboard is ruled out as a comparison too.

**Describe the tools correctly.** The draft implies that the runs exercised the built-in tools of Claude Managed Agents. They did not. The agent had a custom shell and a custom file editor, which the evaluation harness ran in a separate container per task.

**State the sample and the noise.** There were 74 tasks and two runs for each model, so every pass rate rests on 148 attempts. Individual runs vary by 5 to 11 points, and readers should see that before they rank models on a narrow lead.

**Attach conditions to the cost.** Claude Opus 4.7, Claude Opus 4.8 and Claude Opus 5 each cost $8 to $15 per task. That range assumes list prices and the 5-minute prompt cache lifetime, at `high` effort. Add a footnote that 11 of the 148 attempts by Claude Opus 4.7 ended at the model's output cap.